**Q: Why do sandboxes in the claude-quickstarts `openshell/` demo have names like `shs-` plus a chopped-off ID? I'd like a more descriptive prefix.**

NVIDIA OpenShell limits a sandbox name to 19 characters drawn from `[a-z0-9-]`. The demo's `on-work.sh` script, which creates a sandbox for each session, spends those characters on the prefix `shs-` and the last 15 characters of the session ID. Nothing is lost, since the whole ID is kept in the sandbox's `session` label.

You can use a longer prefix, but it has to take fewer characters of the ID so that the total stays within 19. Otherwise `sandbox create` fails with `name exceeds maximum length (N > 19)`.